The v1 flows question of `/scaffold-commerce-agent` (commerce-builder plugin, anthropics/commerce-agents) deals with the five flows that each role has. By default the command copies all five and indexes all five. A smaller v1 still copies the full five but indexes only the chosen subset. A flow whose tools sit on a system that is not wired or is absent stays unindexed. The command gives two cases: purchase-research opens with `search_policies`, and customer-care needs orders and policy content.